Invalidity, infringement and freedom-to-operate work all use claim charts, which map a patent claim's elements against earlier inventions or products. A first-pass chart can be returned in minutes, Anthropic's case study reports, whether the references are uploaded by attorneys or found by Claude. Clickable citations tie each conclusion to its source, letting the attorney verify the reasoning without repeating it. The tool that does this is Charts, the litigation tool from Solve Intelligence.